Discarding conversation history at every compaction pause is unsafe, because the Claude Messages API may pause without having produced a summary. The sign is an empty `compaction` block: its `content` is `null`, seen as `None` in Python, `nil` in Ruby, `Optional.empty()` in Java and `""` in Go, with the field named `Content` in Go and C#. The next request must then retain the original messages. This applies to beta threshold compaction when the `compact_20260112` edit has `pause_after_compaction` enabled.